512 tokens is the threshold to check when deciding whether a repeated set of instructions can be cached on Claude Haiku 5.5. Routing instructions that measure 600 tokens meet the threshold, while a version that measures 450 tokens falls below it and cannot be cached. The figure is stated for Claude Haiku 5.5 (`claude-haiku-5-5`) specifically. It is the model's minimum cacheable prompt length, a limit of the prompt caching feature.